**Q: With `isLocalDevMcpEnabled` false and `isDesktopExtensionEnabled` untouched, I assume only my managed MCP servers can run in Claude Desktop on 3P. Correct?**

No. In Claude Desktop on third-party (3P), that combination still allows these MCP servers:

- Servers in `managedMcpServers`.
- Servers of plugins in the organization plugins directory, including local servers but not `.mcpb` or `.dxt` files.
- Remote servers that other installed plugins bundle, whether from your marketplaces or from users.
- In Code sessions, remote servers that users define in Claude Code's own configuration.
- In Code sessions on 20.24353.0 or later, local servers of plugins that you require or install automatically from `allowedPluginMarketplaces`.

To stop that last group, also set `isDesktopExtensionEnabled` to `false`. The **Allow desktop extensions** switch looks off while the key is unset, so turn it on and off again, then save.